Agreement to within 0.02 in every entry is what puts two batches of Binder Gauntlet scores on one ruler: the rubric's Part 3 table and the PD-L1 back-test measured a day later. The shared entries are the anchor controls. On the three-program mean of ipSAE interface confidence, the negatives gave 0.03 for barstar (PDB 1BRS, chain D) and 0.00 for shuffled natural PD-1, while the binders gave 0.84 for engineered high-affinity PD-1 (PDB 5IUS, chain A) and 0.83 for the natural PD-1 ectodomain (PDB 4ZQK, chain B).